# From screenshot to click in Claude's computer toolset (Python)

Claude's computer use tool has 17 tools, and the beta class `BetaAbstractComputerToolset20260801` exposes them in the Python and TypeScript SDKs. A *driver* is a subclass with one method per tool. You can begin with a partner's driver, or write one; the claude-quickstarts repository offers a minimal VNC example in both languages, which isn't production code.

Two methods are enough to show how seeing and acting connect. Here `display` is your own wrapper around a VNC client, `xdotool`, or similar.

```python
from anthropic.tools.computer import (
    BetaAbstractComputerToolset20260801,
    BetaScreenshotResult,
    BetaToolsetCallContext,
)
from anthropic.types.beta import (
    BetaComputerLeftClickInput,
    BetaComputerScreenshotInput,
)


class Clicker(BetaAbstractComputerToolset20260801):
    def __init__(self, display, **options):
        super().__init__(**options)
        self.display = display

    def screenshot(
        self, context: BetaToolsetCallContext, input: BetaComputerScreenshotInput
    ) -> BetaScreenshotResult:
        data = self.display.png_base64()
        return BetaScreenshotResult(data=data, media_type="image/png")

    def left_click(
        self, context: BetaToolsetCallContext, input: BetaComputerLeftClickInput
    ) -> None:
        self.display.click(input.coordinate, input.text)

    def close(self) -> None:
        super().close()
        self.display.close()
```

The base64 PNG from `screenshot` defines the coordinate system: positions that Claude sends are pixels in that image. In `left_click`, `input.coordinate` holds `[x, y]`, and `None` means click wherever the cursor is. `input.text` names a modifier to hold during the click, for example `"shift"`. The method returns nothing, and Claude reads "Clicked."

Order matters in `close()`. Calling `super().close()` first ensures that no call is still using the desktop when the display shuts down.

This sketch lacks error handling. The SDK leaves local paths visible in a computer tool's error text and returned text, and Claude reads both, cut at 4,096 characters. A finished driver catches exceptions and raises `ToolError` with text of its own.